`runToolsEagerly: true`, used together with `stream: true`, makes the beta tool runner of the Anthropic TypeScript SDK (`anthropic.beta.messages.toolRunner()`) start each tool as soon as the model finishes writing its call. By default, a reply's tools run only after your loop body for that reply ends. A tool that has started runs to the end, even if the reply is cut short or you replace the history. The runner's model, for example `claude-sonnet-5-6`, then never gets the result and may ask for the same call again. Defer calls that aren't safe to run twice with `runner.deferToolCall()`.